The exhibit list and "Notes for the attorney" are two closing parts of the outline template in `/deposition-prep`, a skill in the litigation-legal plugin of Anthropic's claude-for-legal repository. The exhibit list is a four-column table: #, Bates (the number used to cite the document), Description and Used in section. "Notes for the attorney" holds what the outline doesn't capture, such as witness demeanor notes and strategic calls to make in the moment.

```markdown
## Exhibit list

| # | Bates | Description | Used in section |
|---|---|---|---|
```